**Who sends the prompt when the Go session tool runner is in play for Claude Managed Agents, the runner or me? And if my stream drops, can my goroutine simply return?**

You send it. The session tool runner (`client.Beta.Sessions.Events.NewToolRunner`) deals with custom tool calls, while your own event-following function sends the `user.message` event that gives the agent its task.

That function shouldn't return on a dropped stream. In the standard wiring, the runner stops as soon as the event-following function returns, so an early return leaves the rest of the turn with nothing executing your custom tools. The runner's ability to reconnect doesn't cover your loop. Have the function reopen its stream and continue, and let it return only once the turn is over.